**I'm skeptical that wording my goal differently makes Claude answer differently. Is there a quick way to test it myself?**

The Claude Academy course AI Fluency for Scientists (beta) has an exercise for this. Open claude.ai in three browser tabs and send the same prompt in three separate chats, changing only your goal:

```
I'm a [your role] and my work focuses on [your research area]. My goal is to learn more about how AI works. Your goal is to make me a step-by-step plan.
```

In the second tab, the goal sentence becomes "My goal is to accelerate my work using AI." In the third, it becomes "My goal is to improve the quality of my work using AI." Then compare the three answers to see how the framing changed Claude's approach.